When a crew member closes their account, a shipping line's scheduling tool should remove them from a roster. The developer listens with a key for the ferry division alone. Sign-ins and sign-outs arrive, but a closed account never does.

Account deletion (`account_deleted`) is an account-level activity in Claude Platform's Compliance API Activity Feed: it belongs to the member's account, not to one organization. Only a key for the parent organization returns account-level activities. A key for one linked organization, such as the ferry division, returns copies of sign-ins and sign-outs instead, which matches what the developer observed.

Switching the listener to the parent organization's key brings in `account_deleted`, provided that the member's email domain is one the parent organization has verified. An organization with no parent organization does not receive account-level activities at all.